Who makes a plugin's first version live in Anthropic's directory depends on a setting that Anthropic applies. Under **You publish the first version**, selecting **Publish** puts it live. Under **The reviewer publishes only the first version**, the developer still selects **Publish**, but a reviewer does the publishing. Both settings let subsequent passing versions go live on their own, with two exceptions: auto-publish has been turned off, or the plugin is waiting for a reviewer. To see which setting applies, read the **Auto-publish** row on the plugin's **Overview** tab in the developer portal at claude.ai/directory/manage.